**`identity:` entries alongside cloud secret managers on the Agent Proxy**

`identity: aws_credentials` and `identity: gcp_access_token` entries on Claude Code's self-hosted Agent Proxy make sessions' calls use the same identity that reads the cloud secret manager's secrets. With `identity: aws_credentials`, apply the AWS limits and keep Secrets Manager and other risky hosts out of that entry. With `identity: gcp_access_token`, apply the Google Cloud limits and keep Secret Manager and other risky hosts out of that entry.